An app can prove who it is to the PAR (pushed authorization request), token, and revocation endpoints of Claude Platform OAuth (beta) in two ways, both inside the `POST` body. The first pairs an identity provider's JWT in `client_assertion` with `client_assertion_type` set to `urn:ietf:params:oauth:client-assertion-type:jwt-bearer`. The second, open to confidential clients, replaces that pair with a secret:

```json
{
  "client_id": "YOUR_CLIENT_ID",
  "client_secret": "YOUR_CLIENT_SECRET"
}
```

Either way, the app's client ID must be included, under the name `client_id`.